A student building a study planner with Claude on Vertex AI notices something odd while testing her Python helpers. When she passes an empty value, one helper runs anyway and returns a blank result, with no sign that anything went wrong.

Helpers that Claude calls for additional data are tool functions, and a best practice for them is to validate inputs. A tool function should always check that required parameters are present and valid before doing its work. A date/time tool shows the pattern:

```python
from datetime import datetime

def get_current_datetime(date_format="%Y-%m-%d %H:%M:%S"):
    if not date_format:
        raise ValueError("date_format cannot be empty")
    return datetime.now().strftime(date_format)
```

The check sits at the top, so formatting happens only when `date_format` holds a value. She adds a similar check for every required parameter in each function that Claude can call.